In the template used by the Common Room plugin's `generate-account-plan` command, the Executive Summary runs 3-4 sentences and covers relationship status, key opportunity, primary risk and recommended priority. The Account Overview that follows is a table of seven fields, including CRM Owner, Opp Stage (opportunity stage) and ARR (annual recurring revenue):

```
| Field | Value |
|---|---|
| Industry | ... |
| Size | ... |
| Domain | ... |
| CRM Owner | ... |
| Opp Stage | ... |
| ARR | ... |
| Scores | ... |
```